After a server is imported into the MCP Inspector from its Server Card, the entry remembers the card's origin but holds no copy of the card. A card reached by URL is noted as `{ "kind": "url", "cardUrl" }`. One embedded in a catalog is noted as `{ "kind": "inline", "catalogUrl", "identifier" }`. Either object is the value of the `serverCard` field in the Inspector's server list file.